**`agent-proxy-deployment.yaml`**

`agent-proxy-deployment.yaml` is the example Kubernetes Deployment manifest for Claude Code's self-hosted Agent Proxy (public beta). It references the image by registry and `sha256` digest, and it targets a node pool that runs only the proxy. Replace `<your-registry>` and `<digest>` with your image's values, and the three pool placeholders with that pool's label and taint:

```yaml
nodeSelector:
  <pool-label>: <pool-name>
tolerations:
  - key: <pool-taint-key>
    operator: Exists
    effect: NoSchedule
containers:
  - name: agent-proxy
    image: <your-registry>/agent-proxy@sha256:<digest>
```